**Q: Where does mgdb's data come from, and how would I know what license or credit goes with a result?**

In mgdb, the plugin that gives Claude read-only access to proteins from public genomes and metagenomes, data from GTDB, SPIRE and Biohub's ESM Atlas is under the CC BY-SA 4.0 license. Some of the data also comes from the DOE Joint Genome Institute. To tell which terms apply, check the result itself: mgdb shows the license or credit wherever the origin of the data is known. That condition matters, since the license or credit is displayed only for results whose origin is known.